**When the Skills menu has no save, upload or edit actions**

A Claude for M365 user may find that **Save to claude.ai**, **Upload skill** and **Edit skill** are all missing from the Skills menu. That is the result when the organization has switched skill authoring off. If IT on Windows then undoes a store swap, which removes the restored chats and skills from the add-in, the folders moved out during the undo should be retained. Ways of disabling authoring include the Enterprise Admin Console's Office Agents page and the `disabled_features` setting with the entry `skills.authoring`.